**Q: Our admin controls plugins and I can't get Regulatory Legal. So I'm stuck on the compliance brief until they approve it, right?**

You aren't stuck. The Regulatory Legal plugin is optional for drafting a compliance brief in Claude Cowork. If your admin manages plugins and it isn't available yet, skip it. Put the regulation, your product descriptions and your current policies in a working folder, and use a plain prompt:

```
Read this regulation against our product descriptions and current policies. Draft the compliance brief: what changed from the prior rule, which provisions apply to us and why, and for each what we need to do and by when. Save it to the folder for product and compliance leads.
```

That prompt works without the plugin installed.